`access denied by the git proxy` is one of two log signs to search for when sessions fail to start on a Claude Code self-hosted runner launched with `--use-anthropic-git-proxy`. The other sign is a git error naming an `api.anthropic.com` address that contains `/git_proxy/`. Both are found in the runner's log. A runner is the process that executes cloud sessions on your own infrastructure, and self-hosted environments are in public beta on Team and Enterprise plans.